**What a tunnel certificate lookup returns**

Yusuf builds internal dashboards for an IT operations group. His manager wants a page summarizing the CA certificates attached to the company's tunnels, and Yusuf needs to know which fields he can get out of Terraform before sketching the columns.

The `anthropic_beta_tunnel_certificate` data source in the Anthropic Terraform provider (public beta) exposes five read-only attributes, all of type String:

- `archived_at`: when the certificate was archived
- `created_at`: when it was registered
- `expires_at`: when it expires
- `fingerprint`: the SHA-256 fingerprint of its DER encoding
- `id`: the certificate's ID, in the form `tcrt_...`

Because they are read-only, Yusuf does not set them. He supplies the required `certificate_id` and `tunnel_id` and reads the five values back. His layout should allow for empty cells, since `archived_at` is null for a certificate still in the trusted set and `expires_at` is `null` for one that does not expire.